The Claude Academy interactive card, shown in a conversation by the Claude Academy connector, calls the connector itself with the page's path and which images or exercise code it needs. Those calls are logged like Claude's tool calls. Text typed into an exercise isn't saved, and the card sends it to neither the connector nor Claude. Opening a lesson inside the card tells Claude which lesson is open; sometimes picking one instead writes a message from the user asking Claude to teach it. In some apps, the browser loads the card's images and fonts directly from academy.claude.com.